An operations lead at an online store has given a TypeScript agent two functions: one reads an order and the other issues a refund. Reading is harmless, but she wants sign-off before Claude issues any refund, and during stocktaking she wants refunds shut off altogether.

The TypeScript Claude Agent SDK supports this per tool with `permission_policy`. Her functions are custom tools, wrapped in an in-process MCP server by `createSdkMcpServer()`. That call returns a config object. To require approval for Claude's calls to a tool, or to block them, her developer adds a `permission_policy` for that tool to the returned config object. The policy therefore goes on what `createSdkMcpServer()` returns, after the refund tool has been defined with `tool()` and wrapped. The server is still registered by passing it to `mcpServers` in `query()`. For the order-reading tool, she can pre-approve calls by adding it to the allowed tools.